**Moving our Claude workload to Amazon Bedrock, maybe Google Cloud later. Do we lose the ability to count tokens before sending?**

You keep it. Token counting is stable on Amazon Bedrock, and on Bedrock's bedrock-runtime you reach it through Amazon Bedrock's `CountTokens` API. For Google Cloud, it is stable on Claude Models on Google Cloud in both forms, Anthropic managed and Google managed. The feature is also stable on Claude Platform on AWS and on Microsoft Foundry, in addition to the Claude API itself. If you end up on bedrock-runtime, plan your integration around the `CountTokens` API.